**Descriptive on the page, `not_attested` in the response**

A manual control can read Descriptive on the Security posture page while the Claude Compliance API rates it `not_attested`. That happens when nobody is able to attest to it, and the status is `attestation_not_enabled`. If attesting is possible but no attestation is currently in effect, the page reads Not attested and the status is `not_attested`. Once an attestation takes effect with the value Completed (`completed`) or Accepted risk (`accepted_risk`), the control is rated `passed`, and its status becomes `attested_completed` or `attested_accepted_risk` respectively.